**"Invalid webhook signature" in Zoom Team Chat**

"Invalid webhook signature" is caused by a mismatch between the app's Secret Token and Zoom's, according to the Team Chat troubleshooting guide of the Zoom plugin for Claude (anthropics/knowledge-work-plugins). The fix is to verify `ZOOM_VERIFICATION_TOKEN` in `.env`, check the Secret Token under Zoom Marketplace → Features → Team Chat Subscriptions, and make sure the token has no extra spaces or characters. For debugging, the guide logs the expected token and the signature Zoom sent:

```javascript
console.log('Expected token:', process.env.ZOOM_VERIFICATION_TOKEN);
console.log('Signature from Zoom:', req.headers['x-zm-signature']);
```